`controls` is the array that holds an organization's evaluated security controls in a Security posture response from Claude Platform's Compliance API. It always contains at least one object, and every call delivers all of it. The request cannot be narrowed: the endpoint `/v1/compliance/organizations/{organization_id}/security_posture` offers no subresource for a single control or for a summary, and adding any query parameter produces a 400 response.